**How should I phrase a rule so Claude Fable 5.2 still handles file cleanup but gets my OK first?**

State the approval requirement instead of a ban:

```text
ask for approval before deleting files
```

Avoid "never delete files" for this purpose. Claude Fable 5.2 treats any instruction containing "never" as absolute and won't read an exception into it. When you want the model to keep responsibility for an action, spell out the exception, here that deletion is allowed once you approve it. Review other rules with "never" in them the same way, and change system prompt text only in new conversations, since editing `system` before resuming a stored one can return a 400 error. Deletion can be irreversible, so keep your own confirmation step for it too.